A customer of a pottery-class booking site complained that the assistant gave an odd answer, and the developer wants to see from her terminal what happened in that session. She knows `ant models list`, so she expects sessions to sit at the top level too.

They sit one level in. The `ant` CLI, the command-line tool for the Claude API, groups resources that are in beta under the `beta:` prefix. Agents, sessions, deployments and environments are among them. Nested resources are joined with colons, so a session's events are addressed as `beta:sessions:events`, followed by the action:

```bash
ant beta:sessions:events list --session-id session_01...
```

The same prefix reaches the agent itself:

```bash
ant beta:agents retrieve --agent-id agent_01...
```

Running `ant --help` shows the full resource list when she needs another name.